A skill whose required connector is not connected will not be routed to in Anthropic's Small Business plugin, so that requirement has to be recorded when the skill is registered. Registration means adding the skill, the owner's real trigger phrases and any needed connector to the routing table of `smb-router`, the component that enforces this refusal. If the task is recurring, the next step is to offer a schedule. Both steps are described in `skill_authoring.md`, the build-agent skill's authoring reference.